# Glossary of usage identifiers for Claude Managed Agents

These terms appear when you track session consumption in Claude Managed Agents, which is in beta.

**`account_id`**: A grouping field in the usage report of the legacy Usage and Cost API. Its value is the ID of the member who started a session. It applies when the session was started in the Claude Console or with a personal key scoped to a single workspace.

**`active_seconds` and `list_cost`**: Fields of a `usage` object, giving active time and consumption priced at public list rates. Java and PHP spell them `activeSeconds` and `listCost`; C# and Go spell them `ActiveSeconds` and `ListCost`.

**Anthropic-managed service account**: An account that Anthropic creates in every workspace where sessions run. You won't find it among your own service accounts or get it back from the Admin API's service account endpoints. The Console's Usage page does show it: the **Account** filter lists its ID, and its usage is labeled **Managed Agents** when **Group by** is **API key**.

**`service_account_id`**: Another grouping field in the legacy usage report, holding the `svac_...` ID of that managed account. Sessions started with a workspace key or by a deployment are reported here, with `api_key_id` and `account_id` both `null`.

**`session.usage`**: An event, found on the session stream and in the event history, that delivers a cumulative snapshot so that polling is unnecessary. It contains `usage` and, if the session has one, `budget`. C# and Go capitalize these as `Usage` and `Budget`.